# Decision guide: choosing `effort` for the `computer_20251124` tool

Claude Opus 4.7, Claude Opus 4.6 and Claude Sonnet 4.6 support computer use (screenshot, mouse and keyboard control of a desktop) only through the `computer_20251124` tool version, which requires a beta header. When computer use is combined with thinking on these models, internal benchmarking suggests particular `effort` settings.

| Model | Default | Cost-sensitive work |
| --- | --- | --- |
| Claude Opus 4.7 | `high` | `low`, also for high throughput |
| Claude Sonnet 4.6 | `medium` | `low` is a strong option |
| Claude Opus 4.6 | `medium` | `low` is a strong option |

**If you run Claude Opus 4.7,** begin at `high`. Drop to `low` when the workload is high-throughput or when cost is the main constraint.

**If you run Claude Sonnet 4.6 or Claude Opus 4.6,** begin at `medium`, which showed the best ratio of accuracy to cost. Stay away from `max`: on UI tasks it raises token cost and brings no gain in accuracy.

**If you are tempted to turn thinking off to save tokens on Claude Sonnet 4.6 or Claude Opus 4.6,** try `low` instead. On those two models `low` consumes fewer output tokens than running with thinking disabled, since Claude makes fewer mistakes and so needs fewer retries.

**If you are evaluating the newer `computer_toolset_20260801` toolset,** note that these suggestions were given for `computer_20251124`. The two versions also need separate requests. A toolset entry can't be declared alongside a `computer_20251124` entry, nor alongside any other tool named `computer`.